**Q: Our engineers ship fast with coding agents now, and I'm wondering what role is left for the business people. Did Anthropic's sales staff do much while its buying agent was being developed?**

They were closely involved. Carl Johnson, a sales development leader at Anthropic, recommended on September 30, 2026 keeping subject matter experts (SMEs) in the development loop, something he called increasingly valuable as agent coding speeds up development cycles. In the case of the buying agent, Anthropic's chat agent for prospective customers, engineers saved time by using Claude Managed Agents and Claude Code. They used it to work more with the sales team on a customer-centric experience. The team tested the agent early and often, which led to quick iterations.